Assessing risk scenarios, analyzing how a portfolio has performed, researching opportunities, and evaluating sophisticated trading opportunities and hedging strategies are the tasks that one Claude marketplace listing proposes for its plugin. The plugin in question is Clear Street, which the listing also calls Clear Street MCP.